Forty assistant personas, each with a different system prompt, would take forty separate cache writes to warm on the Claude API, and each write is charged at ~1.25×. If nobody knows which personas will be requested, the money goes out regardless, and the total can outweigh the latency that it removes. For that reason it is better not to fire `max_tokens: 0` calls across a wide set of prefixes on a guess, a practice called speculative pre-warming of the prompt cache.